For Claude to use a tool through the Messages API, the request tells it what the tool is called, what it does, which inputs it accepts and what sample inputs look like. Those four pieces map to `name`, `description`, `input_schema` (an object schema with `properties` and `required`) and the `input_examples` list:

```python
{
    "name": "get_team_members",
    "description": "Returns a list of team members for a given department.",
    "input_schema": {
        "type": "object",
        "properties": {
            "department": {
                "type": "string",
                "description": "The department name. Case-insensitive.",
            }
        },
        "required": ["department"],
    },
    "input_examples": [{"department": "engineering"}],
}
```

With a longer description, this is the tool definition shape in the Claude Cookbook's Python tutorial on Programmatic Tool Calling (PTC) from November 24, 2025.